**`~/.claude/projects` and duplicate session IDs**

`~/.claude/projects` contains Claude Code's project directories with their session transcripts. If you copy one of those project directories so that two transcripts end up with the same session ID, `claude --resume <session-id>` doesn't choose between them. Claude Code reports `No conversation found with session ID: <session-id>` and exits with code 1, which avoids resuming one of the copies arbitrarily.